**Why the phone stays quiet while you're typing in Claude Code**

You've enabled the push options in `/config` and Remote Control is active, yet your phone shows nothing while you're entering text in the terminal that hosts the Claude Code session. This doesn't by itself mean the setup is broken. During the time you're typing in that connected terminal, Claude Code doesn't send alerts to the phone. The skipping is normal behavior for Remote Control's mobile push notifications.